# Questions and Answers: Meet the MCP Progressive Disclosure Working Group

**What kind of group is it?**
It is a Working Group (WG) in the Model Context Protocol (MCP) community.

**What does it study?**
MCP keeps its primitives, which are Tools, Resources, Prompts and Tasks, in flat lists. The Progressive Disclosure WG looks at ways of organizing them that go beyond those lists, and asks what MCP servers and MCP clients might each gain from such organization.

**Who leads it?**
Four people hold roles for the initial term. Two are facilitators: Tapan Chugh, from the University of Washington, and Sam Morrow, from GitHub. The maintainer role is held by Cliff Hall of Futurescale, and the core maintainer role by Kurtis Van Gent of Google.

**Whose feedback does it invite?**
Under its goal of evangelizing standards, the WG invites developers and maintainers of large MCP servers and clients to give feedback. The purpose is a migration away from bespoke implementations and toward standardized extensions.

**Whose requirements does it record?**
The WG writes down the diverse requirements of three kinds of participants: clients, servers and gateways.

**What comes out of the work?**
Besides documented requirements, the WG supports reference extensions that represent varied organization strategies. Its recommendations are fed into the SEP process, the path that recommendations about the protocol follow, and the WG refrains from choosing one canonical pattern early.